Two wishes compete at a company that sells crop-irrigation controllers: support wants more firmware tickets fixed automatically, and finance wants each fix to cost less. Their agent runs Claude Opus 4.8. Claude Opus 5 can serve either wish, depending on effort, the per-request setting that trades cost for intelligence. Anthropic compared the two on its 478-problem SWE-bench Pro coding subset, priced as a customer is billed, against one Claude Opus 4.8 run at shipped defaults. At default effort, Claude Opus 5 solved 12 more points of tasks and cost 21% more per solved task. At `low` effort, Claude Opus 5 still beat Claude Opus 4.8's default, for about 30% of its cost per solved task. The team should run Claude Opus 5 at both settings on past tickets: default for the highest fix rate, `low` for the cheapest fixes.